The lead of a comic book publisher's lettering channel insists that she never switched Claude off there, yet a developer's check shows it disabled. He needs to know whether the channel or something above it holds that value.

Read the channel through the Claude Tag API (beta, Claude Enterprise organizations only) with `include_inherited` set to `true`, then inspect `sources`:

```json
{
  "settings": { "enabled": false, "model": "claude-opus-5-6" },
  "sources": {
    "enabled": {
      "type": "slack_workspace",
      "slack_workspace_id": "slws_011CZkZnWa7xPc3uJfZe5LgT"
    },
    "model": {
      "type": "slack_channel",
      "slack_channel_id": "slch_011CZkZmRt4vNq8sHbYw2KdX"
    }
  }
}
```

Type `slack_workspace`, with its `slack_workspace_id`, marks a value inherited from the workspace, so the workspace turned Claude off and she is right. Type `slack_channel`, with its `slack_channel_id`, marks the channel's own value, as with the model in this excerpt.